Renaming a vault credential looks harmless, yet a `limited` cloud sandbox in the Claude Managed Agents beta treats it like other vault writes and returns 403. Those writes include creating or updating a vault, and creating a `static_bearer` or `environment_variable` credential or changing its `auth` (C# and Go: `Auth`). Another organization's key meets the 403 in stages from December 14, 2026, and the session's organization's key at a later date. The small edits caught this way are changes to only `metadata` or `display_name`, spelled `displayName` in Java and PHP and `DisplayName` in C# and Go.